An application that gives custom tools to an agent in Claude Managed Agents (beta) needs to notice each call and answer it. The call shows up among the session's events with the type `agent.custom_tool_use`. Provided that the call is allowed, the answer comes from your side, sent back to the agent as an event of type `user.custom_tool_result`.